# How to read Claude Code's two thinking retries in a gateway log

Operators of an LLM gateway sometimes see a failed Claude Code request repeated. These steps apply when the gateway returned a `400` or `422` with an error body that Claude Code doesn't recognize, and the request carried `thinking` or `redacted_thinking` blocks from earlier turns.

**1. Find the first retry.** Its body matches the failed request. Claude Code sends it in case the error was transient.

**2. Look for the second retry.** It has the same body minus those blocks, and it appears only if the first retry drew another unrecognized `400` or `422`. It tests whether your gateway rewrote the upstream's error for a rejected thinking signature.

**3. Match the outcome.**

- First retry accepted: later requests still carry the blocks, and you do nothing.
- First rejected, second accepted: later requests omit the blocks too. Act only if your gateway rewrites upstream error bodies.
- Both rejected: another retry, such as the retry without tool search, can follow. If none does, the developer sees the original error followed by `If other sessions work and this one keeps failing, start a new session`. Later requests carry the blocks again.

**4. Decide whether to turn the retries off.** A gateway that rejects requests itself, for example under a content policy, may not want them. On Claude Code v2.1.334 or later, developers can disable both:

```bash
export CLAUDE_CODE_DISABLE_REPLAYED_THINKING_PROBE=1
```

This setting has a cost. Any conversation that the second retry would have recovered keeps failing until the developer starts a new session.